**Q: Am I remembering correctly that OpusClip's planned meeting-prep agent delivers its brief 12 hours ahead of the call?**

Yes. OpusClip's planned pre-call research agent listens for new calendar events and drops a brief into the meeting 12 hours before it happens. The trigger is the calendar event itself, so a rep does not have to request the research. That fits the aim OpusClip's B2B revenue team described for its next stage with Claude Code: proactive agents that surface insights on their own, instead of on-demand workflows that wait for a slash command or a scheduled report. The team was still building toward this agent, alongside a campaign-reply triage agent and an account-health watcher.